Hikers ask a C# trip planner on `claude-opus-5-5` to gather trail conditions for a long route. Now and then the reply comes back unfinished, marked as paused, and the developer can't think what text to send next.

No text is needed. The planner uses the SDK thread helper for message threads (beta, header `message-threads-2026-08-12`), which keeps track of a conversation that the server stores briefly. When a response stops with `pause_turn`, the helper resumes it as soon as its send method is called with no messages. In C# and Go that method is `Send()`. Ruby names it `send_message()`, and the other SDKs use `send()`, as in Python:

```python
thread.send()
```

The resume waits for that call, so the planner checks whether `stop_reason` is `pause_turn` and then makes it.